Not every platform shows a snapshot date for Claude models that predate the 4.6 generation. Amazon Bedrock's `bedrock-runtime` does, as in `anthropic.claude-haiku-4-5-20251001-v1:0`, but three platforms list these earlier models under an ID that has no date, so the right string comes from each one's model table. Those platforms are Microsoft Foundry, Claude Platform on AWS and Amazon Bedrock (`bedrock-mantle`).